**Q: Checklist wanted: what do I change before requesting a very long code file from Claude Fable 5.1 at `xhigh` or `max` effort?**

Make two changes. First, size the request's `max_tokens` for the thinking plus the reply, not just the reply length you expect. Second, append a note about that limit to the end of the user message, which makes Claude Fable 5.1's thinking much shorter on prose and code requests. Replace `[max_tokens]` with your actual value.

```text
Everything produced in one reply, including any reasoning or drafting done before the reply, counts toward a single limit of about [max_tokens] tokens. If that limit is reached before the reply is finished, the person receives a cut-off response and has to start over. Composing an entire output or deliverable in full as reasoning and then again as a reply would double the length of the turn without improving the result, so don't do that.

Instead, when the person has asked for a long or effort-intensive deliverable such as a multi-section document, a large table or dataset, or a complete code file, spend extra effort on understanding the request, checking the inputs the answer depends on, settling the structure and other difficult decisions, and otherwise using the reasoning space to reason and the output space to write an output. Usually it is not needed to draft an output multiple times.
```